SDK users and direct HTTP callers hand over an Amazon Bedrock API key (a bearer token) in different ways. A direct HTTP request to Claude in Amazon Bedrock carries the token in a header. With the SDK, the token goes into an environment variable, as in this shell command:

```bash
export AWS_BEARER_TOKEN_BEDROCK="<token>"
```

The variable's exact name is `AWS_BEARER_TOKEN_BEDROCK`.